**My agent calls several tools in a row. After the first tool result comes back, can I set `thinking.type` to off for the remaining calls?**

No. On the Claude Messages API, `thinking.type` should change only between conversation turns, never during a tool loop, meaning the back-and-forth in which Claude requests tools and you return their results. Keep the value you started the turn with until the loop finishes, then switch for the next turn if you still want to. For example, Claude Haiku 5.5 can move to `"disabled"` at that point, provided effort is `high` or lower. Expect a cost even when the timing is right: the change makes cached messages miss, and thinking blocks kept from earlier turns are still billed as input.